**Compaction doesn't hand over cleanly by itself**

Expect a 404 error once the API has summarized a threaded conversation at a token threshold (available with message threads, beta, on the Claude API, Claude Platform on AWS and Claude in Microsoft Foundry). The SDK thread helper meets that error on the turn after a `stop_reason: "compaction"` response. It then resends all the history with the summary block or abandons `thread`. Storage of the resent conversation isn't assured, because older messages precede the block; if it fails, the outcome is a replay each turn or an end to using `thread`.